Does it matter for refusal handling whether Anthropic or Google manages a Claude deployment on Google Cloud? The listed support is identical: a safety classifier can stop a Messages API stream from any Claude model, and the status of this behavior is Available. No other API is listed, so Managed Agents sessions aren't part of the entry. That description of streaming refusals fits Microsoft Foundry too, alongside Claude Models on Google Cloud (Google managed) and Claude Models on Google Cloud (Anthropic managed).